With an hour to review a draft letter holding a dozen legal citations, a supervising attorney named Victor needs to know which ones to check first.

The dsar-response skill in Anthropic's privacy-legal plugin (claude-for-legal repository) sorts citations drawn from model knowledge into three tiers. `[settled]` marks stable, well-known statutory and regulatory references such as GDPR Art. 33, CCPA § 1798.100 and FTC Act § 5, which are still verified before filing but at lower priority. `[verify]` marks implementing regulations, agency guidance, case holdings, thresholds, effective dates and post-2023 amendments. `[verify-pinpoint]` marks pinpoint citations such as subsection letters, volume/page numbers or paragraph numbers. These carry the highest fabrication risk and should always be verified against a primary source. Victor starts with the pinpoints, moves to `[verify]`, and checks `[settled]` last.